Running an agent's tool calls on machines you operate, with Claude itself still running on Anthropic's side, is not yet part of the standard Claude API. That arrangement is the self-hosted sandbox feature of Claude Managed Agents, and every model offers it in beta only. Access to early capabilities of this kind goes through a beta header. The value that self-hosted sandboxes require is:

```text
managed-agents-2026-04-01
```